**Our org gets its own dedicated Anthropic principal for KMS access, right? If so, I'd rather leave the conditions off our Claude Platform on AWS key policy.**

It doesn't. A single AWS service principal, `aws-external-anthropic.amazonaws.com`, is shared by all organizations on Claude Platform on AWS. In a customer-managed encryption key (CMEK) policy, the `aws:SourceArn` condition is what narrows that shared principal's access to workspaces in the AWS account hosting your organization:

```json
"ArnLike": {
  "aws:SourceArn": "arn:aws:aws-external-anthropic:*:<AWS_ACCOUNT_ID>:workspace/*"
}
```

The sample AWS KMS key policy names the service principal in two statements, `AllowClaudePlatformOnAWSCrypto` and `AllowClaudePlatformOnAWSDescribe`. Leave the condition on each of them, and fill in `<AWS_ACCOUNT_ID>` with your hosting account's ID.